The mandatory charts in Task 4 (Chart Generation) of the initiating-coverage skill, part of the equity-research plugin in Anthropic's financial-services repository, are four in number. They are chart_03 Revenue by Product as a stacked area chart, chart_04 Revenue by Geography as a stacked bar chart, chart_28 DCF (discounted cash flow) Sensitivity as a heatmap, and chart_32 Valuation Football Field. All four must be present. They are not extras on top of the 25 required charts; each one appears in that list of 25 with the tag `[MANDATORY]`.